A developer adding a research assistant to a patent-search product wants to try the Claude models launched on November 9, 2026. His company's Claude organization is already set up so that no request data is retained, and he assumes that the trial needs only a new model ID.

Retention terms have to be settled first. Claude Fable 5.2 (`claude-fable-5-2`) and Claude Mythos 5.2 (`claude-mythos-5-2`) both require 30-day data retention. Neither model is available under zero data retention unless Anthropic has expressly authorized it.

That leaves two routes to these models for the patent-search product: use them under 30-day data retention, or obtain express authorization from Anthropic to use them under zero data retention. Claude Mythos 5.2 carries a separate condition as well, since only organizations verified through Anthropic's verification programs can access it.